An engineer has finished checking usage for one Claude Platform on AWS organization and needs to view a second one in another AWS account. The engineer signs out, returns to the AWS Console, and reauthenticates with the IAM role for that second organization's AWS account. These steps are required because the Claude Console at `platform.claude.com` doesn't support organization switching for Claude Platform on AWS.